Out of the box, a Claude API response may hold more than one `tool_use` block, because parallel tool use is enabled until a request turns it off. A developer whose tool loop is built for single calls can opt out. Placement matters: the switch does not exist at the top level of the request, so it has to be nested within `tool_choice`. Its name is `disable_parallel_tool_use`, and the value to send is `true`. In the Python SDK, the argument to `client.messages.create` looks like this:

```python
tool_choice={"type": "auto", "disable_parallel_tool_use": True}
```